**Seeing exactly what the runner egress rule blocks**

To learn which traffic your egress rule stops, the test machine has to match a real Claude Code self-hosted runner, with nothing else filtering its outbound connections. Matching means the runner image, the rule your runners use, and their hosts entry, which maps the name of the self-hosted Agent Proxy (public beta) to its address:

```bash
echo '<proxy-ip> <proxy-host>' >> /etc/hosts
```

On a VM, a firewall outside the machine could also block traffic, so its outbound rules stay off that VM. The container or VM built this way is the throwaway runner.